**If my analytics platform can't do a wealth projection, will Claude just model one for the meeting prep?**

It shouldn't. Under the /pre-meeting skill in Anthropic's Claude for Financial Advisors plugin, each further analytics read must be the platform's own. Where the platform has no read that returns it, Claude is told to say so, leave it out, and never substitute a read of its own.

When a wealth projection is available, it is reported as percentile bands simulated from forward assumptions and labeled a hypothetical range, never a forecast or a plan result. The planning platform's probability of success, where there is one, remains a separate figure. A peer or model comparison is made against the closest-model match that the allocation read returns, or against a model the advisor names.